User account data and Claude Console feedback both stay under Anthropic's key when an organization uses customer-managed encryption keys (CMEK) on Claude Platform. Account data includes names, email addresses, and profile pictures. Feedback means the ratings and comments that members choose to send with the **Feedback** option, which no setting turns off.